**We deploy everything with Kustomize and run several clusters. I was planning to use a setup token for our Claude Enterprise MCP tunnel certificates. Will that work?**

It won't with Kustomize. Deploying the MCP tunnel stack with Kustomize or `kubectl apply` requires the **Your own server certificate** option, in which you create a dedicated certificate authority (CA) and issue and renew the proxy's certificate yourself.

Multiple clusters bring a separate rule. If several clusters share one CA, the **Setup token** option is ruled out, and you need either **Your own server certificate** or **Your own CA**. In your case, Kustomize narrows those two down to **Your own server certificate**. Since that means using your own certificates, the Owner can skip creating a setup token.